Farah is a web developer for an online bike shop. The marketing team says the shop's order count and TikTok's reported purchases do not line up, and she has to find out whether TikTok is hearing about each sale.

In the TikTok Ads Skills by PaidSync.ai plugin for Claude, `tiktok-pixel-events-check` addresses this question. The skill checks whether TikTok is told about the sales and leads that an account optimises for. It looks at each key event received by the TikTok Pixel and by the Events API, the two channels through which TikTok receives those events. Its checks also include deduplication by event ID and the click ID. For Farah's shop, the sale is the key event, so the skill would check its receipt through both channels and its deduplication.